Prototyping a train-journey planner in a notebook, a developer is tired of tracking response identifiers and headers just to avoid resending the chat.

The Python SDK's helper for message threads, a beta Claude Messages API feature, builds each request itself. `client.beta.messages.thread(...)` takes the same fields as a Messages request, such as `model`, `max_tokens`, `system` and `cache_control`, and returns the helper without calling the API.

```python
client = anthropic.Anthropic()

thread = client.beta.messages.thread(
    model="claude-opus-5-6",
    max_tokens=1024,
    system="You help travelers plan rail journeys.",
)

thread.send({"role": "user", "content": "I want a scenic two-day route."})
second = thread.send({"role": "user", "content": "Can it include a night train?"})
```

The first `thread.send` creates the thread with the full conversation. The second continues it and sends only the new message. The helper adds the beta header, so the code never names it.